# Support reply: "Claude is off for our workspace, so why is it on in one channel?"

Hello Dana,

What you're seeing is expected behavior for Claude Tag. Its settings can be stored at three levels, called Claude Tag scopes. The nearest is the channel, next comes its workspace, and the broadest is your organization's Slack defaults. A code channel or a channel shared across an Enterprise Grid can have one more level.

The boolean `enabled` controls whether Claude is on, and the nearest level's value applies. Your workspace stores `false`, but #launch stores `true`, so the channel wins. With no value at any level, it would be `true`.

You also noticed that #launch still uses the workspace's model. That fits: each setting is inherited on its own, so a channel can switch Claude on in a workspace that switches it off and still take the workspace's model.

Instructions work differently. Rather than the nearest text winning, all levels are combined, with the broadest text first and a blank line between the parts. The workspace's guidance therefore still reaches #launch. With no text anywhere, `instructions` is `null`.

To check this, ask an organization owner to open **Organization settings > Claude Tag** in claude.ai. On the channel's page, `enabled` appears as **Enable Claude Tag in this channel**, `instructions` as **Channel instructions** and `model` as **Model**. The remaining labels are **Environment** (`environment_id`), **How should Claude work in channels with guests** (`guest_policy`) and **How Claude participates** (`reply_mode`).

Your scripts can change channel and workspace values through the Claude Tag API, a beta for Claude Enterprise organizations only. The Slack defaults are the exception: an owner edits them in claude.ai, mostly on the **Slack** page.

Regards,
Platform Support